It is the 25th, and Naomi, who runs a six-person cleaning service, isn't sure Friday's wages are covered. She suspects a few clients are late paying but hasn't had time to dig through reports.

With the Intuit QuickBooks in Claude plugin, available in the United States on web and desktop, she can ask in plain words. "Can I cover payroll this month?" has Claude check whether there is enough cash for payroll and bills. "Which customers owe me money?" identifies who is behind, and Claude can then draft a reminder email. For the wider picture, she can ask for her profit and loss or cash flow and follow up on any figure that looks off. If her records are behind, "Catch me up on my books for November" is another way to begin. Claude can make mistakes, so financial decisions belong with a qualified accountant.